**Is an API key needed for Claude Code in IntelliJ IDEA or PyCharm?**

No API key has to be created before using Claude Code with a JetBrains IDE. On the first run of `claude`, a login prompt appears instead. Two kinds of account satisfy it. One is a paid Claude subscription on the Pro, Max, Ultra, Team or Enterprise plan, and the other is a Claude Console account.